While filling in a vendor questionnaire before her firm adopts Claude for Work, a procurement analyst reaches a box asking where the vendor's training data comes from and which parts might include information about people.

Anthropic lists four sources of training data that may contain personal data. The first is publicly available information via the Internet. The second is datasets that Anthropic obtains under commercial agreements with third-party businesses. The third is data that users or crowd workers provide. The fourth is data that customers allow Anthropic to use to improve Claude, such as Claude Code sessions from the Development Partner Program. She can copy those four categories into the box and add that Anthropic does not actively set out to use personal data for training, although it may be included incidentally.